**Q: My understanding is that the Informatica plugin for Claude can tell me whether data is OK to use before I run a query on it. Have I got that right?**

Yes. The plugin's Claude marketplace listing says that it checks four things: ownership, certification, sensitivity and applicable policy. In practice, that means learning who owns an asset, whether it is certified, whether it is classified as sensitive, and which policies cover it. The plugin also gives safe-usage guidance, which the listing describes as "grounded in catalog metadata before querying any data." The basis for the advice is therefore what the enterprise catalog in Informatica Intelligent Data Management Cloud (IDMC) records about the data. An IDMC tenant and the Informatica Catalog Discovery connector are both required.